A second wave of AI pilots can start faster than the first when a center of excellence carries forward the pilot's champions and its proven validation practices. Which use cases enter that wave should follow the cross-functional demand that showcases generate, and whatever failed to earn its place is sunset. Anthropic recommends these moves for the last month of the 90-day roadmap in the Enterprise AI Transformation Guide for Life Sciences.